"Unknown" has a two-part meaning in a Claude Enterprise MCP tunnel leak check: no cluster or host uses the certificate or token, and no Owner recognizes it. The Owner revokes such an item, unless the exception for a certificate authority (CA) with no recorded fingerprint rules that out. Revoked or not, the finding leads to the response for a compromised MCP tunnel.